Grouping spans by `anthropic.session.id` pulls together a whole Claude agent session, with all its threads, across traces. A span is one recorded step, such as a model request or a tool use, and a trace is the record that holds the steps of a request. Before planning that workflow, check the platform: the Claude API, Claude Platform on AWS, and Claude Models on Google Cloud (Anthropic managed) are the three that list OpenTelemetry tracing for Managed Agents.